Scoreboard crops from 1920×1080 gameplay screenshots are all shifted in an esports stats tracker. Its developer scaled the long side to 1,568 px and assumed Claude processed 1568×882.

A standard-tier model on the Claude API resizes that screenshot to 1456×819. The visual token limit (a budget of 28×28 patches) sets the size for nearly all photos and screenshots. The edge limit governs only elongated images such as panoramas or tall phone screenshots, and assuming it puts every coordinate noticeably off target. Anthropic's Python reference implementation computes the size; high-resolution-tier models use `max_edge=2576` and `max_tokens=4784`.

```python
import math

def count_image_tokens(width: int, height: int) -> int:
    return math.ceil(width / 28) * math.ceil(height / 28)

def resized_size(
    width: int,
    height: int,
    max_edge: int = 1568,
    max_tokens: int = 1568,
) -> tuple[int, int]:
    def fits(w: int, h: int) -> bool:
        return (
            math.ceil(w / 28) * 28 <= max_edge
            and math.ceil(h / 28) * 28 <= max_edge
            and count_image_tokens(w, h) <= max_tokens
        )

    if fits(width, height):
        return (width, height)
    if height > width:
        resized_h, resized_w = resized_size(height, width, max_edge, max_tokens)
        return (resized_w, resized_h)

    aspect_ratio = width / height
    lo, hi = 1, width
    while lo + 1 < hi:
        mid = (lo + hi) // 2
        if fits(mid, max(round(mid / aspect_ratio), 1)):
            lo = mid
        else:
            hi = mid
    return (lo, max(round(lo / aspect_ratio), 1))
```